**Q: How do I manage users and permissions for Claude Desktop on 3P? MDM only?**

MDM is one of three routes. Claude Desktop on third-party (3P), where inference runs through a provider your organization configures, is administered from the web-based admin console, and it can also be configured through MDM or a bootstrap server. If you use the Enterprise Admin Console, administrators work in **Organization settings** on claude.ai to add users and groups, connect single sign-on and SCIM, assign administrator roles, and set permission policies for each group. If your deployment is configured through MDM or a bootstrap server, access is managed through that channel instead.